Priya, a policy analyst, spends days on each briefing. She searches the web, copies numbers into a spreadsheet, draws charts and pastes everything into a document. She wants one request to produce a finished report.

The Multi-Agent Research System fits this job. It is the `research-agent` demo in the `anthropics/claude-agent-sdk-demos` repository, a Python example for the Claude Agent SDK. The system coordinates specialized subagents, which are helper agents that each handle one part of the work. Together they research any topic and generate a comprehensive PDF report with data visualizations.

Priya starts it with `uv run python research_agent/agent.py` and types her topic. Researcher subagents search the web, a Data Analyst makes the charts, and a Report Writer assembles the PDF in `files/reports/`.